**Turning the Artifacts setting off**

The Artifacts setting, found in Organization settings > Artifacts on Claude Team and Enterprise plans, blocks access to the organization's artifacts when it is turned off. Nobody can open, edit, download or share them in Claude, including the users who made them, and nobody can open one to restart it. Links already shared stop working until Artifacts is back on, including public links and links for people invited by email. Nothing is deleted. Legacy artifacts and live artifacts are exceptions that keep working.